**Q: I wrote a cleanup job that prunes expired one-turn system messages before each request. Smart optimization or mistake?**

A mistake on two counts. On the Claude API, a system message sent with `"clear_at": "next_user_message"` (beta `mid-conversation-system-clear-at-2026-08-21`) renders nothing once cleared and costs no input tokens, so pruning it saves nothing. It also does damage on models with preserved thinking, such as Claude Mythos 5.2 and Opus 5.5+. Each `thinking` block's `signature` records every message before it, and a cleared message is still part of that record. Deleting it is an edit that drops the later reasoning (`drop_block`) or fails the request (`error`). Turn the job off and leave every earlier copy in its original position, byte for byte.